**Q: I'm new to writing prompts for Claude and don't want to pad them for no reason. In what situations do sample inputs and outputs really pay off?**

Examples, meaning sample input/output pairs placed in the prompt, are particularly useful in four situations. The first is capturing corner cases or edge scenarios, such as a sarcastic tweet in a sentiment task. The second is defining a complex output format, like a specific JSON structure you need Claude to return. The third is showing the exact style or tone you want. The fourth is demonstrating how Claude should handle ambiguous inputs. If your task involves any of these, adding examples is worth the space.